Setting up a new Rust service for typed Claude API structured outputs means covering two needs: producing a schema from a struct, and deserializing Claude's JSON back into that struct.

```rust
use schemars::JsonSchema;
use serde::Deserialize;

#[derive(Debug, Deserialize, JsonSchema)]
struct Ticket {
    title: String,
    urgent: bool,
}
```

The schema side is `JsonSchema` from `schemars`, and the deserializing side is `Deserialize` from `serde`. To get both alongside the Claude Rust SDK, with the needed features enabled, run `cargo add anthropic schemars serde --features anthropic/schemars,serde/derive`.